An escape-room company runs a Claude-powered hint giver that stores no transcripts. It does have an issue tracker where game masters file notes such as "hint gave away the whole puzzle" along with what the player typed.

That tracker is the best available source of inputs for an eval, the combination of test inputs, a runner and grading that shows whether a change to a Claude app helped. Production logs rank first among input sources. When they are missing, or the owner isn't comfortable using them, the next source is bug reports, support tickets and "this went wrong" examples. Inputs that someone complained about are often the most valuable ones.

The practical step is to ask whether a channel or tracker collects these reports, then turn the reported inputs into cases. Hand-written and synthesized examples rank below them.